**Questions from a first week with Claude Managed Agents sessions**

*Can I call `client.beta.sessions.create()` on its own?* No. A session points at an agent that already exists, by ID. Create that agent first with `client.beta.agents.create()`. The agent is versioned and reusable, so one agent can serve many sessions.

*Which version of my agent does a session get?* A bare ID string such as `"agent_abc123"` selects the latest version. To hold a session on a particular version, pass the object `{type: "agent", id, version}`.

*How does the agent get MCP credentials?* List vault IDs, which look like `vlt_*`, in the optional `vault_ids` array when you create the session. Vaults supply MCP credentials with auto-refresh, plus `environment_variable` secrets that are substituted at egress. Decide this up front: a session update request that sets `vault_ids` is rejected.

*How do I tell my sessions apart later?* Give each one a `title`, the readable name that logs and dashboards display. Your own key-value pairs go in the optional `metadata` object.

*Do I have to parse the event stream to see what the agent is doing?* Not while developing. Open `https://platform.claude.com/workspaces/{workspace}/agents/sessions/{session.id}` to watch the session live in the Console.

*What replaces `{workspace}` in that link?* Write `default` only if your API key belongs to the organization's Default workspace. For any other workspace, use that workspace's ID. The session response does not carry it, so copy it from the Console URL bar or store it as a configuration value.